Turn after turn, a chat or an agent run adds to the history that must fit in Claude's context window. The Claude API can relieve this by having Claude summarize the earlier turns server-side and letting the summary replace them. No summarizer of the developer's own is required. This feature is called compaction. It is offered in beta, either as compaction on demand or as compaction at a token threshold.